Some results of a hierarchical listing have a `path` and no file data such as size or hash. When host-side Python code lists a Claude Managed Agents memory store (public beta, a set of text files called memories), these directory-like nodes are mixed in with `Memory` entries, which is why `type` should be tested before touching `content_size_bytes`. This snippet gathers the directory-like paths:

```python
folders = [
    m.path
    for m in client.beta.memory_stores.memories.list(store.id, path_prefix="/")
    if m.type == "memory_prefix"
]
```

Such a node is a `MemoryPrefix`.